**Fix it yourself or contact Anthropic: refused revocations**

Certain revocation refusals in the Claude Platform OAuth beta are yours to correct. A call must name exactly one target among `token`, `connection_id`, and `user_profile_id`, use well-formed IDs, and keep credentials out of the URL query string. Breaking any of these rules returns `invalid_request`. Another refusal needs help from Anthropic support or, if you have one, your Anthropic account team. It occurs when the app isn't set up for the request, and its code is `unauthorized_client`.